How short or long can an expiry be for a file uploaded to the Claude Files API? Thirty minutes is too short and six months is too long. The window opens at 3,600 seconds (1 hour) and closes at 7,776,000 seconds (90 days), in whole seconds, and the clock starts at the moment of upload. Go code using SDK 1.65.0 or later (no beta header) states the number in the `ExpiresInSeconds` field of `anthropic.FileUploadParams`:

```go
ExpiresInSeconds: anthropic.Int(7776000), // maximum: 90 days
```

Once set, that lifetime is fixed, and it is not a guaranteed-deletion control.